The "toggl" skill is the one skill included in the Toggl Time Tracker plugin for Claude. Its description opens with "Track time and pull reports from Toggl Track." It then says to use the skill whenever the user wants to start a timer, stop a timer, log time, check what's running or see time reports.